**How `outputConfig` changes what `build()` returns**

`outputConfig`, given a class such as `BookList.class` in a `MessageCreateParams.builder()` chain, makes the Claude Java SDK produce typed parameters: `build()` yields `StructuredMessageCreateParams<BookList>`. The SDK also generates the JSON schema from the class automatically, aligned with the subset of JSON Schema that structured outputs supports.

```java
static class BookList {
    public List<String> books;
}

StructuredMessageCreateParams<BookList> createParams = MessageCreateParams.builder()
    .model(Model.CLAUDE_OPUS_5_6)
    .maxTokens(2048)
    .outputConfig(BookList.class)
    .addUserMessage("List some famous late twentieth century novels.")
    .build();
```